Internal tools behind your network boundary can be offered to agents without setting up an MCP tunnel, provided the connection to the Model Context Protocol (MCP) server starts within that network. This is how self-hosted Claude Managed Agents works: the server you host sits on the inside and connects to MCP servers from there. The self-hosted option is available by request, and your Anthropic account team is the party to ask.